**Seeing which kind of integration a user linked or unlinked**

When someone connects to GitHub, Google Drive, Slack or a remote MCP (Model Context Protocol) server, Anthropic's Compliance API can report which kind it was through a short string such as "github", "gdrive", "slack" or "mcp". That string lives in `integration_type`, which is optional and nullable. Connections arrive as `integration_user_connected` activities and disconnections as `integration_user_disconnected` activities. To list only these two types, filter the feed:

```
GET /v1/compliance/activities?activity_types[]=integration_user_connected&activity_types[]=integration_user_disconnected
```